**Q: I've never written a Confluence page through the API. Can I send ordinary HTML, and how do links, images and mentions work?**

Headings, text and lists are plain HTML. Confluence's storage format is XHTML with `ac:` and `ri:` namespaced elements for macros and resource links. The confluence plugin's API reference in Anthropic's claude-tag-plugins repository shows `<ac:link>` wrapping an `ri:` element that names a page, an attachment or, for a mention, a user. An inline image is `<ac:image>` wrapping an `<ri:attachment>`.

```xml
<h2>Section</h2><p>Text with <strong>bold</strong> and <em>italic</em>.</p>
<ac:link><ri:page ri:content-title="Other Page" ri:space-key="ENG"/></ac:link>
<ac:link><ri:attachment ri:filename="diagram.png"/></ac:link>
<ac:link><ri:user ri:account-id="ACCOUNT_ID"/></ac:link>
<ac:image ac:width="600"><ri:attachment ri:filename="diagram.png"/></ac:image>
```